# Design note: delivering Bedrock Mantle settings for Claude Desktop on 3P behind a gateway proxy

**Context.** Claude Desktop on 3P (third-party inference) will use the Amazon Bedrock Mantle provider, and traffic will pass through a gateway proxy.

**Endpoint setting.** The key for this purpose is `inferenceBedrockBaseUrl`, a string supported since version 1.2581.0 that covers VPC endpoints and gateway proxies. Its value starts with `https://`, followed by the host and whatever path it needs. Amazon's own Bedrock Mantle hosts require `/anthropic`.

**Delivery options.** The route by which the base URL reaches the device determines whether the user must consent.

| Route | User approval |
| - | - |
| MDM (mobile device management) profile | Not needed |
| Local configuration file | Not needed |
| Enterprise Admin Console | Not needed |
| Bootstrap server (a server that delivers configuration values), address set by machine-scoped device management | Not needed by default |
| Bootstrap server, address set another way | Needed by default |

The `trustBootstrapDelivery` key overrides the default for bootstrap delivery. Bootstrap-delivered URLs must also share the origin of `bootstrapUrl` or be dropped, unless `bootstrapOidc` is set.

**Decision.** The base URL goes in the MDM profile, where it applies without approval.

**Credential.** The same managed profile carries a long-lived token as `inferenceBedrockBearerToken`. That approach is available to any Mantle deployment and requires no per-device preparation.